A code host connection, meaning GitHub or GitLab, is the first entry in the list of tools that the claude-tag-oncall plugin for @Claude in Slack works best with. Connecting it unlocks three things. Claude can look at recent merges and deploys to answer "what changed just before onset". It can link a fix to the actual change. And when the fix is code, it can open a draft PR.